# Code review: launching Claude Code with `MCP_SDK_GENERATION=v1`

**Change under review.** A team launch script now starts Claude Code this way, to get past an OAuth failure on one remote MCP server whose token endpoint is `http://192.168.1.50:8123/oauth/token`:

```bash
MCP_SDK_GENERATION=v1 claude
```

**Comment 1: why the sign-in failed.** On the v2 MCP runtime, Claude Code by default sends an OAuth token request only to an HTTPS endpoint or to one at `localhost`, `*.localhost`, `127.0.0.1`, or `::1`. `192.168.1.50` over `http://` matches none of those, so Claude Code halted before sending anything to it.

**Comment 2: the change does get you connected.** With `MCP_SDK_GENERATION=v1`, the token request can use plain HTTP and the server needs no modification. Each person has to sign in again after starting Claude Code with it. Credentials can then cross the network unencrypted.

**Comment 3: the effect isn't limited to this server.** The same setting turns off the issuer check, which fails a sign-in when the `iss` parameter in the authorization server's redirect doesn't name the issuer from the server's OAuth metadata. That is why it also serves as a way to connect while a server with an issuer mismatch is being repaired. With this line in a shared script, every MCP server loses that protection against mix-up attacks, and a sign-in to any of them can continue past the check.

**Comment 4: a related version detail.** A teammate who saw this refusal for an `http://` endpoint at `*.localhost` should check the Claude Code version. Releases before v2.1.348 refused those addresses too.

**Verdict: changes requested.** Serve the token endpoint over HTTPS and remove the setting from the script.